**Same model and prompt, different machines**

A team has tuned its agent's prompt and tool list in Claude Managed Agents (beta) and now wants bash and file tool calls to run on its own servers. None of that tuning has to be redone, since no replacement agent is needed. What changes is the environment ID given to new sessions and deployments. That ID should now belong to an environment the team creates for running the sandbox on its own infrastructure, and the type of that environment is `self_hosted`.